**One streamed Claude API reply, followed from first event to last**

Imagine asking `claude-opus-5-6` for a short paragraph of plain text and watching the stream go by. A stream is the sequence of events in which the Claude API delivers a response piece by piece. The events of a text reply can be read as a timeline.

1. `message_start` opens the stream. It fires a single time, at the beginning, and carries metadata about the message.
2. `content_block_start` announces a content block, which is one unit of the reply. It fires when a text block or a tool_use block begins.
3. `content_block_delta` repeats many times. Each one holds an incremental update, one per token or chunk.
4. `content_block_stop` marks the point where that block is finished.
5. `message_delta` brings updates about the message as a whole. Both the `stop_reason` and the usage information travel in this event.
6. `message_stop` closes the stream. It fires once, at the end, and means that the message is complete.

In the Python SDK, the raw event iterator makes this visible:

```python
for event in client.messages.create(
    model="claude-opus-5-6",
    max_tokens=64000,
    messages=[{"role": "user", "content": "Describe a lighthouse"}],
    stream=True,
):
    print(event.type)
```

Steps 5 and 6 are easy to confuse. Code that wants to know why generation ended should look at `message_delta`, because `message_stop` is the completion signal and the reason has its home in the other event.

Token counts have a second location. A program that uses the `client.messages.stream()` helper can call `stream.get_final_message()` and read a value such as `final_message.usage.output_tokens`. The raw `stream=True` form shown above does no final-message accumulation, so there the `message_delta` event is the place to find usage.